**Claude Code v2.1.238 and dropped-message reports**

Claude Code v2.1.238 marks when the sending session started learning that a cross-session message, one sent to another of your sessions on the same machine, had been discarded by the recipient's inbox. Versions before v2.1.238 gave the sender no report of the discard. On v2.1.238 and later, the report reads `Cross-session message was dropped at the recipient session's inbox`.